The `verification_portal_account_unlinked` activity appears in the feed that Anthropic's Compliance API serves at `GET /v1/compliance/activities`. It means that an account which had earlier been linked in the Verification Portal was unlinked from the organization. Which account was removed is given by the `account_id` string, whose value is an AWS account ID, a Google Cloud project number, or a user profile ID (for example "uprof_01HX..."). The schema name for the object is `VerificationPortalAccountUnlinked`.